**I want an agent to pull text out of scanned PDFs, convert some Office files, and typeset a report. How much of that can a Managed Agents cloud sandbox do out of the box?**

Each step has a pre-installed tool in the `cloud` environments of Claude Managed Agents (beta).

For PDFs, you have the Poppler utilities `pdftotext` and `pdftoppm`, plus `qpdf`. Scanned pages call for optical character recognition, which `tesseract` provides with English language data; keep that in mind if your scans are in another language. Headless LibreOffice converts Office documents, and `pandoc` handles document conversion. TeX Live covers typesetting through `pdflatex`, `xelatex`, and `latexmk`.

Should the job involve media, ImageMagick (`convert`, `identify`) manipulates images, and `ffmpeg` processes audio and video.